Suppose a key can list Claude Tag bundles with `GET /bundles` but fails when it tries `POST /bundles` to create one. The beta Claude Tag API, available on Claude Enterprise plans, splits permission by HTTP method: reading with `GET` takes the `read:claude_tag` scope, and changing things with `POST` or `DELETE` takes `write:claude_tag`. Switch to a key that has the right one, keeping in mind that write access reaches credentials and network access configured by people in claude.ai. A request whose key lacks the required scope fails with `api_key_scope_missing` in `error.details.error_code`.